**I figured a read-only key could only fetch the plugin files I can already see in claude.ai's admin settings. Is that right?**

It reaches further than that. On the Download Plugin Version Archive endpoint of Anthropic's Plugins API, available to Claude Enterprise organizations, all three accepted read scopes can download the files of plugins in members' personal marketplaces. Those scopes are `read:plugins` and `read:org_audit` on an Admin API key, and `read:compliance_org_data` on a Compliance Access Key, the last of which is accepted only while the Compliance API is enabled. The access includes files that claude.ai's admin settings do not show, so what appears in the admin settings is not the limit of what such a key can retrieve.